**Downloading the Claude Desktop `.deb` directly on Linux**

The `claude-desktop` `.deb` file is the installable package for the Claude desktop app on Linux, which is in beta and supports Ubuntu 22.04 or later and Debian 12 or later. It can be downloaded straight from Anthropic's repository when installing through that apt repository isn't possible. The command below reads the repository index, finds the newest package for the machine's architecture, and saves it to the current directory.

```bash
curl -fLO "https://downloads.claude.ai/claude-desktop/apt/stable/$(curl -s "https://downloads.claude.ai/claude-desktop/apt/stable/dists/stable/main/binary-$(dpkg --print-architecture)/Packages" | grep '^Filename: pool/main/c/claude-desktop/claude-desktop_' | sort -V | tail -n 1 | cut -d' ' -f2)"
```